**Choosing tools so an agent sees current elapsed time**

If a team of Claude agents should see an up-to-date `[elapsed …s]` line as often as possible, route more of their work through steps that hand control back to your code. Each handoff leads to a new Messages API request, and each new request gets a freshly rendered clock line. Server-side tools offer no such handoff, since they run while the response is still being sampled. The Claude Cookbook's Python recipe on multi-agent latency pressure and budgets gets these refresh points from client-side tool calls.